A team lead at a publishing house wants six editors to try Claude through the company's Microsoft Foundry resource next week. Nobody has time to register an application in Entra ID for a short trial.

An API key is the simplest start in Claude Desktop on 3P, the Claude Desktop setup that uses a third-party inference provider. The resource's key goes in `inferenceFoundryApiKey`, a string key available since version 1.2581.0 that holds the API key for Microsoft Foundry inference. In the app's configuration window, the administrator sets **Inference provider** to **Foundry** and **Credential kind** to **Static API key**, then fills in **Azure AI Foundry API key** and the resource name.

Devices need no preparation. The key is a long-lived shared secret distributed in the managed profile, so it gives no per-user identity. That suits a proof of concept or a single team.